A transcript scan that skips tool results can overlook connector text. Claude, in some organizations, routes such text through a file, and a remote (cloud) session transcript from the Claude Enterprise Compliance API then normally places it at the end of the `tool_result` block as additional `text` entries. These are not guaranteed to be present, and transcripts of local sessions on users' machines lack them, so examine tool inputs too. Two header lines identify the entries:

```text
[Text from file sha256:<hash>:<path>]
[Text from file <path>]
```

The first marks outgoing text, and the second marks a saved connector result.